# Seat tiers and Products in the Claude for Government setup wizard

A tenant is an agency's Claude for Government deployment, and it contains one or more organizations into which people are placed when they sign in. A tenant administrator prepares a new tenant with the tenant setup wizard. Two of the wizard's steps, **Seat tiers** and **Products**, appear only in some tenants.

## When the steps appear

The number of active organizations decides where the two steps are completed. In a tenant that has one active organization, the tenant setup wizard includes both **Seat tiers** and **Products**. In a tenant that has more than one, the work moves to the organizations: the owner of each organization completes the two steps in that organization's own setup wizard, called the organization setup wizard.

## What seat tiers control

Seat tiers set the spend limits for each person. They are a different setting from the spend cap in the tenant wizard's Seats and spend caps step, where a tenant administrator gives each organization its seats and can optionally set a cap for that organization.

## What the Products step controls

The **Products** step determines which Claude products members can sign in to. Claude Desktop, Claude Code, and Claude for Microsoft 365 are examples of the products it covers. Completing this step is optional.

## Two tenants compared

An agency that runs a single active organization has its tenant administrator work through **Seat tiers** and **Products** along with the other tenant wizard steps. An agency that runs three active organizations has three owners, each of whom handles seat tiers and product access in a separate organization setup wizard. The tenant administrator at the second agency does not see those two steps in the tenant wizard.